# Sequence: from a total count to rule-shaped groups in tres-rollup-rules

The tres-rollup-rules skill, in the TRES Finance plugin for Claude Code, moves from a single overall number to groups that map directly onto rollup rules, which consolidate repetitive sub-transactions into one entry per interval.

**First, the size of the job (Step 1).** Claude runs `subTransaction(timestamp_Gte: $ts_Gte, timestamp_Lte: $ts_Lte) { totalCount }` to count the sub-transactions in scope. For an all-history analysis, the two timestamp arguments are dropped altogether.

**Next, a short report.** The user is told how many wallets were found, how many rules exist, how many of them are active, and how many sub-transactions fall in scope.

**Then discovery begins (Step 2).** The skill calls this its core analysis. Aggregation queries reveal which (wallet, asset, direction) groups hold the most repetitive volume.

**The main grouping runs (Step 2a).** The `subTransaction` query receives these arguments along with the date bounds:

```graphql
excludeRollups: true,
groupBy: ["belongs_to", "asset", "platform", "balance_factor"],
aggregations: [
  { field: id, function: COUNT, alias: "count" },
  { field: fiatValue, function: AVG, alias: "avgFiat" }
]
```

Results are read from `groupedAggregations { groupKey results { alias value } }`, giving a count and an average fiat value for each group.

**The keys are mapped to rule fields.** A `groupKey` supplies exactly the four fields that a rule needs: the wallet id for `internalAccountId`, the asset key for `assetId`, the platform and the balanceFactor. No names or symbols have to be guessed.

**Last, the groups are examined more closely.** Discovery drills into discriminating filters, the optional conditions that narrow what a rule claims.